**The member access setting in Claude Tag**

The member access setting lets an organization restrict who can use Claude Tag in Slack. Members outside the restriction are declined when they mention `@Claude`. Without such a restriction, the default applies: anyone in the workspace can use Claude in a channel, because sending a mention there doesn't require the sender to have a Claude account or seat.